The dispatcher app for a removals company mixes two sorts of lookup: van availability, which the company's own code answers, and a tool that runs on Anthropic's infrastructure. The developer wants one planning routine to use both and assumes the two must be stitched together by hand.

Programmatic tool calling (PTC) on the Claude API handles the mix. Claude writes a script that invokes tools as functions, and the script runs in the code execution container, which Anthropic hosts. Whenever the script calls a tool, the container pauses, the call is executed, and the result returns to the running code. This holds for a client-side tool, executed by the developer's harness, and for a server-side tool, executed on Anthropic infrastructure. The van lookup still runs in the company's code while the container waits.